**Q: What stops internal details leaking into a customer quote from Claude for Manufacturing's quote-build skill?**

The skill has Claude read the customer quote block alone and reject it if it holds:

- any hours figure or low, expected or high range
- any rung (hours-ladder level), path or source of an hour
- a cutting-data basis label (`plant_library`, `estimator_entered`, `fusion_default`)
- any variance, `probable_standard`, or anything from `cost_down_proposals`
- any rate value, or a figure that is one times something
- the word "margin" in any form
- a description of the pricing rule used
- any customer's name but the addressee's

A rejected block is rewritten before anything is sent, not annotated. The full list is in the plugin's `shared/secret-config.md`, under "The outbound document check".